**A control shows Passed on the Security posture page but `failed` in the Compliance API. Which cases do that?**

This happens with an automatic control whose check is failing while a Completed attestation is in effect. An attestation is a person's recorded statement about a control. The page displays that control as Passed, while the response of `GET /v1/compliance/organizations/{organization_id}/security_posture` gives it a `rating` of `failed`. As a result, a `failed` count built from the API can be higher than the page's, and the `passed` count can be lower.

The `failed` rating also covers controls that someone attested as Failed, the value `control_failed`. When you tally `failed` entries, keep in mind that both of these kinds of control are included.